**My MCP servers stopped loading in the middle of a Claude Code session and I changed nothing. What could cause that?**

One possible cause is that an administrator added a `managed-mcp.json` file while your session was running. Claude Code 2.1.326 (November 16, 2026) added a message that explains why MCP servers stop loading in that situation, so look for it in your session. The same release changed how a `managed-mcp.json` added mid-session takes effect: it may apply at the next check, and open sessions need a restart for it to apply in full. If the message points to this file, restart the session and take questions about it to your administrator.